**Decision guide: which Enterprise Frontier Safeguards offboarding path fits the customer?**

A platform on the Claude API that stops Enterprise Frontier Safeguards (EFS) for a customer has three actions available: moving traffic, removing the eligibility mark from the customer's user profile, and deleting that profile. The right combination depends on what happens to the customer next.

**The customer continues without EFS and without zero data retention (ZDR).** Move their traffic off EFS, then remove the mark. The user profile stays.

**The customer continues with ZDR.** Move their traffic off EFS and stop there. The mark that covered EFS also covers ZDR, so it remains.

**Anthropic also approved the customer's own EFS application.** Taking off your mark leaves that approval intact, and the profile's `programs.efs` field (`Programs.Efs` in C# and Go) can keep its value or get it back. The traffic move is the action that ends EFS through your platform.

**You want to replace the profile of a customer you still serve.** The user profile of a current customer shouldn't change. When a replacement is necessary, it has to fit within the limit on changes. Deleting a profile takes the mark with it, which matters for a customer who keeps ZDR: move them to a new, approved user profile first, and delete the old one afterward.

**You are deleting the profile.** No separate step is needed to remove the mark, since deletion does that. The API does reject the delete until every workspace linked to the profile is archived.